After a board meeting, a nonprofit's secretary has several chores in Kiteworks: save her typed notes as a new document, check what last month's agenda said, fix a misnamed report, and clear out an old draft. She wonders whether an AI assistant could handle all of them.

Each chore falls under the file management features of the Kiteworks MCP Server, a plugin in the Claude marketplace that connects AI assistants to Kiteworks through the Model Context Protocol (MCP). An assistant using it can perform seven file actions: upload, download, read contents, create from content, rename, move and delete. Her notes become a file through creating from content, the agenda is checked by reading its contents, the report is renamed, and the draft is deleted.